**Q: I've built agent loggers before, and attribution is the hard part. How do the hooks in the Multi-Agent Research System know which subagent made a given tool call?**

The link is a field named `parent_tool_use_id`. In the `research-agent` demo from `anthropics/claude-agent-sdk-demos`, the Lead Agent spawns a Researcher subagent through the `Task` tool and gets an ID, for example "task_123". Every tool call from that Researcher then includes the ID:

```python
parent_tool_use_id = "task_123"
```

The demo's SDK hooks, which intercept each tool call before and after execution, use this value to identify the subagent behind the call. A `WebSearch` or `Write` call carrying "task_123" therefore traces back to the Researcher spawned under that ID, even though Researchers run in parallel.